**Q: I'm adding an export button to my MCP app widget. I figure I can hand the plain CSV text straight to the download call. Will that do?**

No, the `content` field must be a base64 string, so encode the CSV first. The call is `app.downloadFile({ name, mimeType, content })` on the `App` class from `@modelcontextprotocol/ext-apps`. It performs the download through the host, which is needed because the widget's iframe sandbox blocks a direct `<a download>` link. The `build-mcp-app` skill in Anthropic's `mcp-server-dev` plugin shows a CSV export like this, with `mimeType: "text/csv"`:

```js
const csv = rows.map((r) => Object.values(r).join(",")).join("\n");
app.downloadFile({
  name: "export.csv",
  mimeType: "text/csv",
  content: btoa(unescape(encodeURIComponent(csv))),
});
```